**Q: I run IT for a dev team using Claude Code. Can I stop people from bringing their own skills, hooks and MCP servers through their personal or repo config?**

Yes, with `strictPluginOnlyCustomization`. This Claude Code setting blocks four kinds of customization (skills, agents, hooks and MCP servers) when they come from user and project sources. If you only want to block one kind, there is a sub-key for each:

- `strictPluginOnlyCustomization.agents` blocks agents
- `strictPluginOnlyCustomization.hooks` blocks hooks
- `strictPluginOnlyCustomization.mcp` blocks MCP servers
- `strictPluginOnlyCustomization.skills` blocks skills

The parent key and all four sub-keys have managed scope, meaning they belong in the settings your organization deploys. They aren't keys for `~/.claude/settings.json`, `.claude/settings.json` or `.claude/settings.local.json`.